**I heard Claude Code cloud sessions are locked off from the internet, so anything that installs packages is impossible. True?**

That's not accurate. Restricted network access is one of the security controls on the virtual machine that hosts a Claude Code cloud session, but the level of internet access is something you can configure. If your task has to reach the network, for example to install packages or to fetch data, you set how much internet access the cloud environment gets. Installing packages is therefore possible in a cloud session; when a task depends on it, configure the environment's access level to suit.